**`capabilities.effort`**

`capabilities.effort` in the Claude API's beta Models API shows whether a model supports effort (reasoning_effort) and at which levels. A `supported` boolean covers the feature overall, and there is one entry per level: `low`, `medium`, `high`, `xhigh` and `max`. The `xhigh` entry can be `null`.

```json
{
  "effort": {
    "high": { "supported": true },
    "low": { "supported": true },
    "max": { "supported": true },
    "medium": { "supported": true },
    "supported": true,
    "xhigh": null
  }
}
```